**Q: The action-creator skill in the email-agent demo covers writing templates, but I want the internals, like how the server side and frontend handle these one-click actions. Where is that documented?**

Look at `ACTIONS_SPEC.md` in the project root. The action-creator skill in the email-agent demo of the anthropics/claude-agent-sdk-demos repository names that file as the full specification of actions, the user-specific email operations that run when clicked in the chat interface. According to the skill, it gives complete details on six topics:

- complete type definitions
- the ActionsManager implementation
- the WebSocket protocol
- frontend integration
- advanced examples
- logging and the audit trail

For your question, the ActionsManager, WebSocket protocol and frontend integration topics are the closest matches.